**The helper that missed an hour of discussion**

Mei spent an hour with Claude Code settling naming rules for a mobile app. Then she had Claude hand off a refactor, and the result ignored half of what they had agreed.

The cause is how subagents start. In Claude Code, a subagent is an assistant that takes on a delegated task, and every subagent other than a fork begins with a fresh, isolated context window. It doesn't see the full conversation history, the skills already invoked, or the files Claude has already read. It works from a delegation message that Claude composes to summarize the task, and in auto mode it can also receive copies of the user's recent messages. Mei should name the decisions that matter when she asks Claude to delegate. When phases share significant context, the main conversation is the better place for the work.